Editing a custom theme's colors does not require quitting Claude Code, because a session that is already running picks up new and changed theme files. A restart is called for only when the first theme file you create is missing from `/theme`, and then a single restart is the step to take. The live reload works because Claude Code watches the `~/.claude/themes/` directory.